**Counting blocks before trimming old reasoning**

An assistant turn from Claude Sonnet 5.5 holds two thinking blocks side by side, and three later turns hold one each. For removal purposes that makes four units, because neighbors inside a turn are treated as one. A client may send units 2-4, 1-3 or 2-3, since each choice leaves an unbroken stretch. Had the conversation been compacted, "oldest" would mean the first thinking following the compaction block. This is the contiguous-window rule of preserved thinking in the Claude API.